**Q: We run Claude for M365 through a third-party platform rather than Claude accounts. So Sentry only ever gets a minimal report, right?**

Only after the add-in has loaded the user's sign-in. From that point, each error report in a third-party platform deployment holds just these items: the error type, where in the code it happened, the add-in's version, the Office app with its platform and version, the sign-in type, and the name of the built-in tool that failed.

Before the sign-in has loaded, reports are fuller. A report from the sign-in page, for example, also includes other details about the failure, the hosts the add-in contacted, the add-in pages visited, and the browser's user agent string.